`/status` in Claude Code does not reveal whether a session refuses cross-session messages, which are the texts that Claude sends between your sessions. A session with `crossSessionInbound` set to `refuse` looks unchanged in its own `/status` output, and it also looks unchanged in the listings that other sessions on the same machine show. To confirm that a refusal is in effect, check the settings files that apply to that session.